Setters at a crossword publisher type their clue lists into a web form, so by the time PHP handles a submission the text already sits in `$clues` and no file exists on disk. The developer wants it uploaded for Claude under a sensible name.

The Claude Files API accepts content from memory. In the Anthropic PHP SDK, `FileParam::fromString()` builds the `file:` argument from three things: the content, a file name and a content type.

```php
use Anthropic\Core\FileParam;

$file = $client->files->upload(
    file: FileParam::fromString($clues, 'clues.txt', contentType: 'text/plain'),
);
```

Here `'clues.txt'` is the name given to the upload, and the bytes come from `$clues`. Calling `$client->files` with no beta header needs SDK 0.43.0 or later, since the Files API has left beta.